A memory-store mount error is one way a self-hosted worker can fail a work item it has claimed for a Claude Managed Agents (beta) session. The failure is quiet: the event stream shows no error event, and the session rests at `idle` with `stop_reason: requires_action`. Getting the work moving again means returning it to the queue, where the next worker claim picks it up. Sending a `user.interrupt` event does that.